A junior developer's report on cloud Cowork usage at a retail chain always shows exactly 100 sessions, whatever the week.

He is reading only the first page. The Compliance API's `GET /v1/compliance/apps/sessions/remote` lists remote sessions (Cowork sessions in Anthropic-managed cloud environments) with at most `limit` per page. The default is 100, the minimum 1 and the maximum 500.

Pagination moves forward only. He takes `next_page` from each response, sends it back as `page`, and stops once `next_page` is null:

```http
GET /v1/compliance/apps/sessions/remote?limit=500
GET /v1/compliance/apps/sessions/remote?limit=500&page=<next_page value>
```

The token is an opaque string. His code should pass it along unchanged and never parse or interpret it, because the format may change without notice.